`scopes_supported` is the discovery document field that enumerates the scopes of signing in with Claude, a Beta Service. It contains four values:

- `openid`
- `email`
- `profile`
- `offline_access`

Client type doesn't narrow the list, as both client types can request any of the four. Linked billing is a different case: it relies on its own billing scopes, which are separate from these sign-in scopes.